# How to recover from Claude Code errors in cloud sessions and self-hosted environments

Some Claude Code messages appear only in a particular kind of environment, and two of them point to a specific computer where you must act. Read the message for the machine or path it names before doing anything else.

## A cloud session can't find a required sandbox

The message is `its settings require a command sandbox, and none is available there`. A command sandbox is the restricted environment in which commands run.

1. Note the Linux computer that the message names.
2. Set up the sandbox prerequisites on that computer.
3. Restart Claude Code on the same computer.

## A cloud session can't write to a folder

The message includes `does not let a cloud session write into a folder that Windows or PowerShell runs code from`. This edit falls to you. Go to the computer named in the message and make the change there yourself.

## A self-hosted session gets no worktree

In a self-hosted environment, Claude Code can report `No worktree was made or entered, because this session didn't start with the repository at <path>`. A worktree is an additional git working directory for a repository. Choose according to whether you need one:

- **Without a worktree:** ask Claude to `cd` to the repository.
- **With a worktree:** ask Claude to run `git worktree add` and then `cd` to the new worktree.

For the second option, a request might read:

```text
Run git worktree add for this repository, then cd to the new worktree.
```